Ben, an executive assistant, refreshes his inbox constantly because he once missed a pressing request from his manager. He needs a loud alert for those messages only, and a way to find them again later.

The `boss-urgent-watcher.ts` example in the email-agent demo (anthropics/claude-agent-sdk-demos) fits. It is a listener, a TypeScript file exporting `config` and `handler`, with id `boss_urgent_watcher` and event `email_received`. It acts only when the sender includes "boss@company.com" and the lowercased subject includes "urgent", "asap", "important" or "critical":

```typescript
export async function handler(email: Email, context: ListenerContext): Promise<void> {
  if (!email.from.includes("boss@company.com")) return;

  const subject = email.subject.toLowerCase();
  const isUrgent = subject.includes("urgent") ||
                   subject.includes("asap") ||
                   subject.includes("important") ||
                   subject.includes("critical");

  if (!isUrgent) return;

  await context.notify(`🚨 Urgent email from boss: "${email.subject}"`, {
    priority: "high"
  });

  await context.starEmail(email.messageId);
}
```

A matching email produces a high-priority notification and gets a star. Ben substitutes his manager's address.